Concurrency and packing are two levers for a Claude API job whose finish time matters. Concurrency means running independent tasks at the same time; packing means placing several items in one request, where the task allows it. With these in place, rate limits bound how long the job takes. Because packing changes what the model reads, quality per item must be checked on an eval, the workload's quality test.